**When the TRES Finance plugin imports my contacts spreadsheet, what does it actually send to TRES for each row?**

The tres-import-contacts skill, part of the TRES Finance plugin for Claude Code, makes up to two GraphQL calls for every row that passes validation. First comes `setCustomAccountName`, which gives the blockchain address its contact name. Second is `setCustomAccountNameLabelTags`, which attaches the row's tags, and this call is made only when the row has tags. A row with a name, an address and the tag `Exchange` therefore produces two mutations, while a row with an empty Contact Tag cell produces just the name mutation. Both go through the `execute` tool of the user-tres-finance MCP server.